Managed Agents is listed as supporting `search_result` blocks on three platforms, with all models on each: the Claude API, Claude Platform on AWS and Claude Models on Google Cloud (Anthropic managed). A `search_result` block wraps your own text with a source and a title. On these platforms, Managed Agents takes the blocks only in tool results, every block needs `citations` with `enabled` set to `true`, and `agent.message` events don't include citations.